# Briefing: where onboarding outputs go in Claude for Manufacturing

**Subject.** The output-handling rules of the `onboarding` skill, which configures Anthropic's Claude for Manufacturing plugin for a plant. The plugin lives in the anthropics/claude-plugins-official repository on GitHub.

**Documents belong in the reply.** The skill's instruction to Claude reads: "Every document this skill produces is printed in the reply, in full." An additional saved copy is fine if it is Word or Excel, and `.txt` is ruled out. Delivering a file in place of the reply is not allowed. The skill explains that the reply is what the person reads and where the delimited blocks and outbound checks sit, so a document that exists only on disk has not been seen or checked.

**Three handling rules come from `shared/replies.md`.**

- A record passed to another skill is saved and summarised. It is never pasted as raw YAML.
- Memory blocks are written where the plant's memory lives.
- The name on an approval is asked for and is never taken from the account.

**The plant's readable record is a generated page.** The config profile page is an HTML artifact that follows the house style in `shared/artifact-style.md`. It renders the `## Plant context` memory block, which holds the plant's configuration, and the skill has it regenerated instead of hand-edited. For each commercial rate, such as a labour rate, the page shows three things: the rate's state, who gave it and the date. The value of a rate is never rendered on it.